**Connecting the commerce-agents shopping agent to a store**

To attach the shopping agent from anthropics/commerce-agents to a particular store on the Messages API, a deployment supplies its own `StorefrontBackend`, the location of the agent's skills, and a `ShoppingAgentConfig` that can set values such as `brand_name`. It may also pass a `commerce_common.memory.MemoryStore` and its own client (covered in `docs/deployment.md`), though both can be left out. These go in as the `backend`, `skills_dir`, `config`, `memory_store` and `client` arguments of `ShoppingAgent` from `shopping_agent_runtime`. The call below omits the optional two.

```python
agent = ShoppingAgent(
    backend=your_backend,
    skills_dir=Path("shopping-agent/skills"),
    config=ShoppingAgentConfig(brand_name="Your Store"),
)
```